**Q: Planning an experiment grid for a long-conversation assistant on the Claude API. How should compaction and message threads appear in it?**

First check whether they can be combined. A message thread lets each call after a conversation's first send only its new messages. Context editing (clearing older content on the server) and compaction (summarizing history) target the same long conversations, so a thread may exclude a technique your workload needs. The thread's field rules and unsupported features decide that.

Where the thread does exclude it, measure the two as alternatives: one version with the thread, another with the excluded technique. In a grid that searches across several latency techniques, they become alternative combinations, and each is tested on its own.